**`expires_at` is not the deadline for a tool result**

On a paused Claude API response, `expires_at` falls later than the moment a pending programmatic tool call times out, so it cannot serve as the deadline for returning the result. In programmatic tool calling, Claude's code waits in a code execution container for the client's `tool_result`. That wait ends after about 4 minutes with a `TimeoutError` raised inside the code. The clock starts when the code makes the call, which is before the paused response reaches the client, so the usable time is less than the full period.